**Lazy loading and batching for plugin MCP servers**

Lazy loading, according to the plugin-dev plugin's mcp-integration skill, means that Model Context Protocol (MCP) servers in Claude Code plugins connect on demand. Not all servers connect at startup, the first tool use triggers the connection, and connection pooling is managed automatically. The skill also recommends batching similar requests when possible:

```
# Good: Single query with filters
tasks = search_tasks(project="X", assignee="me", limit=50)

# Avoid: Many individual queries
for id in task_ids:
    task = get_task(id)
```